# Decision guide: where to add `inferenceCredentialKind` for Claude Desktop on 3P

Claude Desktop on third-party (3P) with an LLM gateway can report:

```text
no credential configured for provider "gateway": set inferenceCredentialKind or one of the credential fields
```

The configuration that the app is using lacks `inferenceCredentialKind: "interactive"`. The right fix depends on where the app gets its configuration.

**Do devices get a managed profile that doesn't set `bootstrapUrl`?**
Put the key in the profile that you push to devices.

**Does the app get its configuration from a bootstrap server?**
A bootstrap server supplies configuration to the app in its response. Return the key in that response, and then quit and reopen Claude Desktop. Adding the key to the managed profile changes nothing in this setup. If the error also contains `bootstrap response failed validation`, this is the case you are in.

**Is the bootstrap server a Claude apps gateway?**
A Claude apps gateway sets the connection keys in its response by itself, so its configuration gives you no way to add this key. Earlier gateway versions send `inferenceGatewayAuthScheme: "sso"` where `inferenceCredentialKind` would be. Choose one of two remedies:

1. Upgrade the gateway to the current Claude Code version, and then quit and reopen Claude Desktop.
2. Update Claude Desktop to a version that reads `inferenceGatewayAuthScheme: "sso"`.